`BrowserKeyInput` is the input object for the `key` action in the Claude Messages API browser toolset. Its `text` field is a string containing the key, chord or space-separated sequence to press. The optional `repeat` field is the number of times to repeat; it defaults to 1 and has a minimum of 1 and a maximum of 100. An optional `tab_id` names the tab to act on. This input sets a repeat count of three for "Tab":

```json
{
  "text": "Tab",
  "repeat": 3
}
```